**A proxy setup that stops applying once a profile is chosen**

Suppose environment variables route your `ant` CLI commands through a proxy on the way to the Claude API, and you then add `--profile` to use a named profile. Unless you pipe a key or token to the command, three inputs no longer count: `ANTHROPIC_BASE_URL`, an `Authorization` line in `ANTHROPIC_CUSTOM_HEADERS` (the variable for extra HTTP headers), and an `X-Api-Key` line in that same variable. Give the proxy's address through the profile's `base_url` or through the `--base-url` flag.

```bash
ant --profile <name> --base-url <proxy-url> models list
```